**Q: Wrote my breakout room listener class. How do I hook it up to the meeting? (Zoom Windows Meeting SDK, C++.)**

Registration goes through the breakout room controller. Get the `IMeetingBOController*` from `meetingService->GetMeetingBOController()`, check that it is not null, and pass your `IMeetingBOControllerEvent` implementation to `boController->SetEvent(boListener)`.

The partner-built Zoom plugin in Anthropic's `knowledge-work-plugins` repository does this in one function, where `BOControllerEventListener` is its class implementing `IMeetingBOControllerEvent`:

```cpp
void SetupBreakoutRoomListener() {
    IMeetingBOController* boController = meetingService->GetMeetingBOController();
    if (!boController) {
        std::cerr << "[BO] ERROR: Failed to get BO controller" << std::endl;
        return;
    }

    BOControllerEventListener* boListener = new BOControllerEventListener();
    boController->SetEvent(boListener);

    std::cout << "[BO] Breakout room listener registered" << std::endl;
}
```

If the controller comes back null, the example logs an error and returns without creating the listener.